**Do expired certificates take up a slot on an MCP tunnel? (Claude Enterprise)**

*Our tunnel's Certificates list has two entries, but one expired. I figure expired ones don't count, so I can add a new CA. Right?*

They do count. A Claude Enterprise MCP tunnel allows two certificate authorities (CAs), and an expired certificate occupies a slot unless it's revoked. When **Certificates** shows two unrevoked entries, apply the first case that matches:

1. A replacement is partway done and setup didn't stop at the two-certificate limit: make no room, and carry on using the old fingerprint from your records.
2. Two clusters, or two first hosts, each use one of the CAs: remove one install.
3. Anything else: revoke an unused certificate.